**What a feedback analysis prompt for Claude contains**

A good prompt for analyzing user feedback in the Claude app has two parts: the sources to analyze and the questions to answer. The sources might be Intercom conversations, a CSV of survey responses and PDF interview notes. Useful questions include these:

- What issues keep showing up across different feedback sources?
- Do different requests point to the same underlying need?
- Which complaints seem most urgent, based on how users describe them?
- What is worth prioritizing, and what is noise?